**The explore subagent in Claude Code**

The explore subagent is an agent in Claude Code, distinct from the main agent of the session, that can give a general summary of a codebase. It can be run without being in plan mode, the mode where Claude can't edit files and gathers information for an implementation plan. Running it this way suits someone who has no intention of making changes afterward.